A null error crashes a newsroom archive tool that turns old crime reports into long timelines with Claude Message Batches. Its code reads a continuation value from every result that ended early, and one result had none.

Enabling Resumable Messages (beta, header `resumption-2026-10-08`) doesn't guarantee a resumption token, the value that continues a paused turn. A batch request can stop early without one. Refusals are a firm case: a refusal in a batch never carries a resumption token.

The tool needs three branches. If `stop_details` in a `succeeded` result's message contains `resumption` with `type` equal to `available`, the `token` goes back in a new batch. If the request was refused, there is nothing to send back, and it follows the procedure for retrying refused batch requests. Any other early stop with no token follows the Resumable Messages troubleshooting guidance for continuing a turn without one.